Three controls in the Code Modernization plugin's early-access live progress pane show up only under a condition. Interrupting the turn while agents are working is done with **stop the run**. Opening the sign-off dialog while the brief is still unsigned takes **sign the brief**. Switching to the next system, when a workspace has several, uses **system 1/2**. The remaining controls load the **Next** step into the prompt box (**put in prompt**), open the deck for reviewing rules (**review rules**), and close or restore the pane (**hide** / **show pane**). The plugin is published in anthropics/claude-plugins-official.